**Routing support tickets in the Claude Cookbook "Basic workflows" recipe**

Routing is a multi-LLM workflow in which one model call classifies an input and a second call handles it with a prompt chosen for that class. The Claude Cookbook recipe "Basic workflows", published December 19, 2024 and written in Python, illustrates the pattern with customer support: it analyzes the content of each ticket and sends the ticket to the prompt of the appropriate team. The recipe is a sample implementation of the concept and is not production code.

The teams live in a dictionary called `support_routes`. Its four keys are lowercase strings, "billing", "technical", "account" and "product", and each value is a specialized prompt. All four prompts share a shape: a sentence that assigns a role, five numbered guidelines, a line on tone or style, and a closing "Input: " label.

A loop passes every ticket in the list `tickets` to the `route` function together with the dictionary:

```python
for i, ticket in enumerate(tickets, 1):
    print(f"\nTicket {i}:")
    print("-" * 40)
    print(ticket)
    print("\nResponse:")
    print("-" * 40)
    response = route(ticket, support_routes)
    print(response)
    print("+" * 80)
```

The function `route(input: str, routes: dict[str, str]) -> str` reports its decision as it works. It first prints the list of available routes, then a "Routing Analysis" that holds the model's reasoning, then the "Selected route". Only after those three items does it call the chosen prompt and return the reply. A reader of the output can therefore see, ticket by ticket, which team was picked and why, before reading the answer that the team's prompt produced.